# Timeline: from first request to paused script

This trace follows one turn of programmatic tool calling on the Claude API with `claude-opus-5-6`. The feature lets Claude call your tools from code in a sandboxed container, and it requires the code execution tool at `code_execution_20260120` or later.

**The request goes out.** It has the three required parts: `code_execution` among the `tools`, a `query_database` tool marked `allowed_callers: ["code_execution_20260120"]`, and a user message asking for the top 5 customers by revenue. The tool's description says in detail that it returns rows as JSON.

**Claude writes a script.** Told to expect JSON, `claude-opus-5-6` attempts to parse the result in code:

```python
import json

rows = json.loads(await query_database({'sql': '<sql>'}))
top_customers = sorted(rows, key=lambda x: x['revenue'], reverse=True)[:5]
print(f'Top 5 customers: {top_customers}')
```

Only five rows get printed. A richer description of the output schema improves how well such processing can be written.

**The script calls the tool.** A timeout of about 4 minutes begins here, before the client has received anything.

**The paused response arrives.** It ends with `"stop_reason": "tool_use"`. Its `content` can contain a `text` block, a `server_tool_use` block named `code_execution` with the script in `input.code`, and a `tool_use` block for `query_database`. Next to `content` sits the container:

```json
"container": {"id": "container_xyz789", "expires_at": "2026-01-20T14:30:00Z"}
```

**The client runs the query.** Part of the 4 minutes is already spent. The result must go back with `container_xyz789`, or the API rejects the request. If the client takes too long, the waiting call raises `TimeoutError` within the script. The `expires_at` value is later than that timeout and is not the deadline.